Two entries can arrive on the first page even though a client asked the Claude API for a single workspace membership per page. The reason is pagination: the implicit default-workspace entry, flagged `implicit: true`, is accompanied by one explicit membership so that a cursor for the next page can be derived. Client code should therefore allow for up to 2 items on page one when it sets `limit=1` on the beta List Workspaces For Service Account endpoint, `GET /v1/organizations/service_accounts/{service_account_id}/workspaces`.